`GET /v1/sessions/{session_id}/threads/{thread_id}/stream` is the endpoint that streams the events of one thread in a beta Managed Agents session. Its path has no `/events` segment. The session-level stream endpoint does include that segment: it is `GET /v1/sessions/{session_id}/events/stream`. In the Anthropic TypeScript SDK, the two endpoints correspond to the methods below.

```
// GET /v1/sessions/{session_id}/threads/{thread_id}/stream
client.beta.sessions.threads.events.stream(threadID, { ...params })

// GET /v1/sessions/{session_id}/events/stream
client.beta.sessions.events.stream(sessionID, { ...params })
```